"Include sensitive topics in memory" is a Claude setting that governs whether topics such as health or beliefs can enter Claude's memory. Unless the user turns it on, those topics stay out. The setting is part of Claude's Memory feature, which the Claude changelog describes as working across chat and Cowork in the cloud.